**People keep saying "write a driver" for Claude computer use. What is a driver, structurally?**

In the Claude Python and TypeScript SDKs, a desktop driver is a subclass of `BetaAbstractComputerToolset20260801`, the beta class for the computer use tool. Through that tool, Claude receives screenshots of a desktop and uses its mouse and keyboard. Your subclass supplies one method per tool, such as `screenshot` or `left_click`, and the method body performs the action on your desktop, for example through a VNC client or `xdotool`.

The toolset has 17 tools, and a driver can cover a subset of them. The SDK sends each tool without a method to the API as disabled, so a class with five methods leaves the other twelve disabled.